**If I ask Claude to walk through a contract and annotate it with the pdf-viewer plugin, I get to approve the markup before it's applied, right?**

Right, that is how the collaborative annotation workflow is written in the view-pdf skill from Anthropic's anthropics/knowledge-work-plugins repository. Claude is told to open the document with `display_pdf` and then read the relevant page range using the `get_text` action of the `interact` tool. Next it proposes a batch of annotations, describing what it will mark. Only on approval does it apply them with `add_annotations`, together with `get_screenshot`. It then shows you the result, asks for edits and iterates. At the end, it should remind you that the annotated PDF can be downloaded from the viewer toolbar.